Once training ends, a computational biologist preparing a figure wants to group his cells into clusters and plot them in two dimensions, using the gene and the surface protein information together.

A trained totalVI model, used for CITE-seq data (RNA plus surface proteins), returns its joint RNA-protein latent space through `model.get_latent_representation()`. The reference in the scvi-tools skill of Anthropic's Bio-Research plugin stores it in `adata.obsm["X_totalVI"]` and runs scanpy's neighbor search on it, followed by UMAP for visualization and Leiden clustering at resolution 1.0:

```python
adata.obsm["X_totalVI"] = model.get_latent_representation()

sc.pp.neighbors(adata, use_rep="X_totalVI")
sc.tl.umap(adata)
sc.tl.leiden(adata, resolution=1.0)

sc.pl.umap(adata, color=['leiden', 'batch'])
```

The argument `use_rep="X_totalVI"` is what points the neighbor step at the joint space. The final line colors the plot by cluster and by batch.